**Q: We've got users who were put into RBAC groups before we adopted the Anthropic Terraform provider. How do I bring one of those existing memberships under Terraform?**

Import it as an `anthropic_beta_rbac_group_member`, the resource that represents a User's membership in an RBAC Group in the Anthropic Terraform provider (`anthropics/anthropic`, in public beta). The import ID has two parts joined by a slash, in the form `<rbac_group_id>/<user_id>`. The RBAC Group's ID comes first and the User's ID comes second. With the `terraform import` command, it looks like this:

```shell
terraform import anthropic_beta_rbac_group_member.example_beta_rbac_group_member '<rbac_group_id>/<user_id>'
```

Substitute the real group and user IDs for the two placeholders. The name `example_beta_rbac_group_member` is the example's resource name, so swap in the name from your own configuration.